Teams on Claude Platform on AWS or Google Cloud (Anthropic managed) can use only one of two Claude Code CI integrations: GitLab CI/CD, which every provider supports. The other integration is unavailable to them. It does run on the five remaining providers (Microsoft Foundry, Google Cloud (Google managed), Amazon Bedrock, the Anthropic Console, and a Claude subscription), and it is Claude Code GitHub Actions.